`renderPreview()` is the example function in the data-explorer template of Claude Code's Playground plugin. It renders the preview as syntax-highlighted output, using `<span>` tags with color classes by token type. Chained regex `.replace()` calls wrap SQL keywords in class `kw`, table names in class `tbl` and quoted strings in class `str`, and the result is assigned to the `innerHTML` of the `preview` element.

```javascript
function renderPreview() {
  const el = document.getElementById('preview');
  // Color-code by token type
  el.innerHTML = sql
    .replace(/\b(SELECT|FROM|WHERE|JOIN|ON|GROUP BY|ORDER BY|LIMIT)\b/g, '<span class="kw">$1</span>')
    .replace(/\b(users|orders|products)\b/g, '<span class="tbl">$1</span>')
    .replace(/'[^']*'/g, '<span class="str">$&</span>');
}
```